**The `fast-mode-2026-02-01` beta header**

`fast-mode-2026-02-01` is the beta header for fast mode on the Claude API. As of October 15, 2026, it is still needed on fast mode requests to Claude Opus 5 and Claude Opus 4.8, because fast mode for those two models remains in research preview. Claude Opus 5.5 is different: its fast mode left research preview on that date, and the header became optional for it. Code that calls Claude Opus 5 or Claude Opus 4.8 in fast mode should keep sending the header.